The Claude Code Security Reviewer Action, from the repository anthropics/claude-code-security-review, falls back to default false positive filtering instructions when no custom file is provided through its `false-positive-filtering-instructions` input. Its documentation describes these defaults as a comprehensive set of exclusions and criteria for filtering out false positives, tuned to work well for most applications. A custom file is therefore optional, and filtering still takes place without one.